A technical writer has rewritten three paragraphs of setup instructions for Claude for Legal. She wrote no code and only edited existing text, so she isn't sure the contributor terms reach her work. The project's Individual Contributor License Agreement v2.2 defines a "Contribution" as any original work of authorship, including any modifications or additions to an existing work, that is intentionally submitted to Anthropic, PBC. The submission must be for inclusion in, or documentation of, any of the products that Anthropic owns or manages, which the agreement calls the "Work." Edits to existing material are named in the definition, and so is documentation, so her original rewrite qualifies once she intentionally submits it for that purpose.